The MCP Governance Working Group does not pick people for maintainer roles in the Model Context Protocol project. Maintainer selection and succession are out of its scope. Lead Maintainers appoint Core Maintainers, and Core Maintainers approve Maintainers. What the Governance Working Group may do is recommend improvements to the process by which these selections are made.